**An invoice reader whose JSON keeps breaking**

A developer building a bookkeeping app asks Claude to pull the vendor, date and total out of each invoice. The prompt says "reply only with JSON", and a pile of regular expressions cleans up replies before they reach the parser. Some still fail.

Structured outputs in the Claude API replace that workaround. They hold Claude's response to a JSON schema that the developer supplies, so a response that finishes normally is valid and can be parsed. The guarantee is tied to a normal finish.

There is no extra tool to declare. Structured outputs enhance the Messages API in one or both of two places: the format of the response, and the validation of tool parameters. The bookkeeping app needs the first, so its Messages API request carries the invoice schema in `output_config.format`.